Management event and Data event are the two CloudTrail classes for actions on Claude Platform on AWS. Management events are control-plane operations. They include calls to the workspace, external key and telemetry destination routes under `/v1/organizations/`, and calls to the `/v1/compliance/` routes. Data events are high-volume, data-plane operations. They include calls to `/v1/messages`, message batches, `/v1/models`, `/v1/files`, `/v1/skills`, `/v1/user_profiles`, `/v1/agents` and `/v1/sessions`. The `/v1/organizations/` prefix does not settle the class, because usage and cost actions are Data events.